**Why Claude would not save into a Homebrew folder on a Mac**

A Mac user who asked Claude to operate an app and save a file into Homebrew's folders, a shell start-up location, or another hidden or protected folder would find that the save did not happen there. Naming a document with a hidden or otherwise protected name was ruled out as well. Both limits came from a change to Cowork's computer use feature on macOS, shipped in Claude Desktop v2.42304.0 on 2026-10-15.